A balance sheet, a cash flow, a company snapshot and an income statement are the four things named by the tools `get_balance_sheet`, `get_cash_flow`, `get_company_snapshot` and `get_income_statement`. These four make up the tool list on the Claude marketplace page for Zacks Data, the plugin that offers Zacks Investment Research's financial data for use in an AI chat.